A `null` or `false` purge value in the `az keyvault show` output means the Azure Key Vault isn't ready for Claude's customer-managed encryption keys (CMEK). Fix it before going on, bearing in mind that the change can't be undone. The vault must also report `true` for RBAC authorization (`properties.enableRbacAuthorization`). The irreversible setting is purge protection, exposed as `properties.enablePurgeProtection`, and its required value is `true`.